**Response handling for Claude Sonnet 5.6: thinking blocks, refusals, display**

Response-handling code for Claude Sonnet 5.6 has two jobs in every Messages API migration. It must handle thinking blocks, the response content that holds the model's thinking. It must also handle refusals in every category, checking for `stop_reason: "refusal"` before reading the content, with fallback configured so that another model can retry where that is allowed. A third job is conditional: set the thinking display if the app shows thinking text or the text between tool calls.